**"Compare these eight vendors" runs as one slow loop. Better design?**

*My agent on Claude Managed Agents researches each vendor in turn and then writes a summary. It works, but it feels like the wrong structure.*

That task fits a multiagent session, in which a coordinator agent delegates pieces of work to other agents inside one session. In Claude Managed Agents (beta), choose it over one long single-threaded loop when either of these is true:

- The work splits into independent pieces: several sources to research, many files or records to process, or anything shaped like "look into N things, then summarize".
- One piece would fill the agent's context with reading.

Eight vendors are eight independent pieces. The exception is an agent that answers one question at a time, which shouldn't get extra agents that redo or grade its answer.